A regional cinema chain is merging its north and south websites, and support has spotted something odd: one moviegoer has two loyalty accounts, though she logged in to both sites with the same Claude account. Each site had been registered separately.

The cause is how signing in with Claude (in beta) identifies people. Every OAuth app receives a different user identifier, `sub`, for the same person. The northern site's app saw one `sub` for her and the southern site's app saw another, so the chain's database treated her as two customers.

The way to avoid this is to keep sign-in on one production app for the life of the integration. If that app needs another return address, such as one for a connector, it is added as a further redirect URI on the app's **Settings** tab in the Claude Console.